**`error.details.error_code` in Validate Plugin Marketplace Archive responses**

`error.details.error_code` is the field in the response body that carries an endpoint-specific error code from the Claude API's Validate Plugin Marketplace Archive endpoint, `POST /v1/organizations/plugin_marketplaces/validate_archive`. For this endpoint's own errors, its value is `unsupported_charset` (HTTP 400) or `sandbox_egress_restricted` (HTTP 403). The endpoint tests a zipped plugin marketplace for synchronization into claude.ai. As part of the Plugins API, it serves Claude Enterprise organizations only, and neither Claude Platform (Claude Console) organizations nor organizations with HIPAA readiness enabled have access.